The Cyber Verification Program (CVP), Anthropic's program for verified security professionals using Claude, has an email requirement for every tier. If you apply as an organization, use an account whose email address is on your organization's domain, where that's applicable. The account's email address can't be changed later, so the correct address has to be entered at the time the account is created.